Only one credential should reach the Claude API with each request, so a gateway that has its own token needs to strip `Authorization` before passing traffic on. The client still has to send both values on API version `2026-10-21`. Java v3 chains `.putHeader("Authorization", "Bearer " + gatewayToken).putHeader("X-Api-Key", apiKey)` on the builder. C# v13 retains `AuthToken` and puts `X-Api-Key` in `ExtraHeaders`. Go v2 retains `option.WithAuthToken` and adds the key through `option.WithHeader`:

```go
client := anthropic.NewClient(
	option.WithAuthToken(gatewayToken),
	option.WithHeader("X-Api-Key", apiKey),
)
```